**I've built a few tool-calling agents. What actually changes if I give Claude a way to run code?**

Anthropic's April 2026 agent harness article says a code execution tool, such as a bash tool or a language-specific REPL, lets Claude write code that expresses tool calls and the logic between them. Claude then decides which results to pass through, filter or pipe into the next call without touching the context window. Only the output of the code execution reaches its context.

Anthropic argues that this moves the orchestration decision from the harness (the software scaffolding around the model) to the model itself. It adds that because code is a general way for Claude to orchestrate actions, a strong coding model is also a strong general agent.